Limited networking that still lets the hosted anthropics/commerce-agents merchant agent reach the business's MCP server is set when the environment is created. The config has type `cloud`, turns on `allow_mcp_servers` and puts the MCP host in `allowed_hosts`:

```json
{"name": "back-office",
  "config": {"type": "cloud", "networking": {"type": "limited", "allow_mcp_servers": true,
             "allowed_hosts": ["<YOUR_HOST>"]}}}
```

The repository's Managed Agents quick start posts this body to `https://api.anthropic.com/v1/environments`, with `anthropic-beta: managed-agents-2026-04-01` and `anthropic-version: 2023-06-01` among its request headers.